**A cloud gateway on internally used public address space**

Some organizations number their internal network from public IPv4 blocks. By default, Claude Code's `/login` won't connect to a cloud gateway in such a range, because it accepts only gateways on private addresses. From Claude Code v2.1.268 on, an administrator can declare those public blocks in a managed source on the machine so the gateway is accepted. The setting for that declaration, which has no value until it is configured, is `gatewayInternalNetworks`.